**Q: Any way to get my own entry into the `/model` picker in Claude Code?**

Set the environment variable `ANTHROPIC_CUSTOM_MODEL_OPTION`, which Claude Code 2.1.78 added so that a custom entry appears in the `/model` picker. How the entry is displayed can be adjusted with two optional companion variables, formed by adding the suffixes `_NAME` and `_DESCRIPTION` to that variable name. That gives `ANTHROPIC_CUSTOM_MODEL_OPTION_NAME` and `ANTHROPIC_CUSTOM_MODEL_OPTION_DESCRIPTION`. Since both suffixed variables are optional and only affect display, the base variable alone is what adds the entry to the picker.